# Decision guide: making a Claude agent cheaper or faster

Four Claude Cookbook recipes deal with what an agent costs and how long it takes. The choice depends on which quantity hurts and on whether the system is an agent configuration or a team of agents.

**The bill is too high for production.** Start with "Cost Optimization on the Claude API" (August 2026). This guide is driven by evals and applies the Claude API's cost levers one after another, with the goal of running agents on frontier models at production cost.

**Responses are too slow.** "Latency Optimization on the Claude API" (November 2026) is the counterpart for speed. It tries each latency lever against a real eval and looks for the fastest configuration that still clears your accuracy bar.

**Web reading consumes most of the tokens.** Consider "Orchestrator pattern: big models for planning, small models for execution" (July 2026), which uses the `multiagent` config of Claude Managed Agents. A frontier model keeps the planning and the synthesis, while inexpensive search workers read the web in parallel threads. The recipe compares this team with a rigor-matched solo-frontier control using real bills. Cost is metered and attributed per thread through `usage.list_cost`, and a session budget acts as the guardrail on fan-out.

**Time needs to matter to a team.** "Multi-agent teams under latency pressure and budgets" (September 2026) supplies starter code for a lead agent with helpers that share a wall-clock. It offers two ways to put time pressure on them. One is a time-matters sentence, and the other is a latency budget placed on the clock line.